**First week with the Python SDK. What's the smallest Claude Sonnet 5.6 script that won't be rejected and prints just the answer?**

This one follows the model's request rules. It has no sampling parameters, no prefilled assistant turn and no forced tool use, and it omits `thinking`, so adaptive thinking applies:

```python
client = anthropic.Anthropic()

response = client.messages.create(
    model="claude-sonnet-5-6",
    max_tokens=4096,
    messages=[{"role": "user", "content": "Compare queues and stacks"}],
    output_config={"effort": "medium"},
)

print(f"Stop reason: {response.stop_reason}")
for block in response.content:
    if block.type == "text":
        print(block.text)
```

The loop filters on `block.type` because a Claude Sonnet 5.6 response can begin with `thinking` blocks, which breaks code that reads `content[0].text`. Printing `stop_reason` matters too: thinking counts toward `max_tokens`, so a response can stop with `"max_tokens"` before any text appears. The `effort` value sets how much the model thinks.